**Sonnet 5.5 at high effort**

Sonnet 5.5 at high effort scored 97.5% correct in the Claude Cookbook's latency eval published November 2, 2026, with a 4.0s p50 (median task time), an 8.7s p90 (90th percentile) and a cost of $0.0201 per task. The baseline, Opus 5.5 at medium effort, scored 98.4% with a 6.2s p50, an 11.8s p90 and $0.0377 per task. Haiku 5.5 at low effort fell to 90.4% correct in the same Claude API eval.